Eight of the 24 tools in one Claude marketplace plugin carry no `google_`, `html_` or `batch_` prefix. Two start with `ai_`, namely `ai_gateway` and `ai_visibility_campaigns_list`. The remaining six are `action_board`, `agentic_catalog_sources`, `botify_config`, `calculator`, `get_credit_usage` and `knowledge`. The plugin, which brings GEO and SEO data from Botify into Claude, is Botify MCP.